`isLocalDevMcpEnabled`, set to `false`, is one of three steps an administrator takes to limit what runs outside the sandbox in Claude Desktop Code sessions. Hooks that run a command, local (stdio) MCP servers, and Claude Code mods all execute beyond the sandbox's network and file limits. The other two steps are turning off user hooks and stopping user-installed mods from loading.